# Worked Example: Competitor Research with the Parallel Plugin

Suppose an analyst has a CSV file listing rival companies and wants to study them using the Parallel plugin for Claude, which offers web search, research and scraping of public pages.

The analyst starts by gathering sources. Finding sources for a competitor analysis is one of the uses that Parallel's marketplace listing suggests, alongside finding sources for a fact check. Next come prices: the listing also proposes Parallel as a web scraper for data extraction from pricing pages, so the analyst points it at each rival's public pricing page.

The remaining work leans on the plugin's CLI skills, which add data enrichment, FindAll and web monitoring for company research and market research. To get the command-line tool ready, the analyst uses `parallel-cli-setup`, a skill that installs or upgrades the Parallel CLI, authenticates, and checks the account balance.

With the CLI in place, the analyst applies `parallel-data-enrichment` to the CSV file. That skill adds web-sourced fields in bulk, for instance CEO names, funding and contact info. It would accept the companies as inline data as well, and it works equally on lists of people or products. Multi-turn use is supported.

If the final write-up quotes code samples from a competitor's API, one more suggested use applies: Parallel can fact-check code examples against API docs.